A cardiologist consulting on a drug study is asked to check whether the draft protocol says enough about watching participants' hearts.

The clinical-trial-protocol skill in Anthropic's healthcare plugin (anthropics/healthcare on GitHub) treats two heart-related parts of Section 8.2 as conditional. When ECG monitoring is required, the protocol specifies a 12-lead ECG, names the formula for the corrected QT interval (QTc), either Fridericia or Bazett, and defines a QTc prolongation threshold for concern. The skill's example threshold is QTc >480 ms or an increase >60 ms from baseline.

When cardiac assessments are required, an echocardiogram or MUGA scan measures left ventricular ejection fraction (LVEF), and the protocol defines how much LVEF decline leads to dose modification or discontinuation. Both are timed per the Schedule of Activities. The skill gives no example LVEF figure, so the cardiologist should check that the draft defines one.